A recruiter who wants to look up, analyze or change hiring records by writing ordinary requests to Claude needs a link between Claude and the system that holds them. For teams whose candidates, applications, jobs, interviews, scorecards and offers are kept in Greenhouse, the Claude marketplace lists such a link, which it says covers those record types and more. It is the Greenhouse connector, which runs on the official Greenhouse MCP server.